Installing Claude Code from Windows PowerShell 5.1 can stop at a failed TLS handshake, for example with `Could not create SSL/TLS secure channel`. Turning on TLS 1.2 is a fix specific to that PowerShell version. Do it by assigning the security protocol:

```powershell
[Net.ServicePointManager]::SecurityProtocol = [Net.SecurityProtocolType]::Tls12
```

Stay in the same window afterward and launch the installer from it:

```powershell
irm https://claude.ai/install.ps1 | iex
```